Three things must line up before a new `step_up_credential_enrolled` entry reaches an integration through the Compliance API Activity Feed. The organization needs a parent organization, that parent must have verified the domain of the member's email address, and the request must use a key for the parent organization. When the entry arrives, its `organization_id` is `null`, because the event is tied to the member and to no single organization. Entries that follow these rules are the activities that belong to an account, or account-level activities.